**Q: Our Claude Enterprise org has "Plugins and skills" off. Do synced plugins still work in Cowork or the Code tab?**

They don't. Since November 30, 2026, a Claude Enterprise organization with the "Plugins and skills" switch off has synced plugins blocked in two more places: Cowork and the Code tab in Claude Desktop. Synced plugins were already blocked in chat when the switch was off, so the change extended an existing block to these two areas. Anthropic described this behavior in its Claude changelog entry of December 7, 2026, which also announced the Plugins page for Enterprise plans.